Rendering a room in an interior-design app takes a long time, and while it runs, the progress panel for the Claude agent shows nothing new. The same freeze happens when a designer steps away from an approval prompt.

The cause is the shape of the client. A simple C# loop over a Claude Managed Agents (beta) event stream answers one call at a time. In this sketch, `Run` is your own method that executes a custom tool and sends its result:

```csharp
await foreach (var e in stream.Enumerate())
{
    if (e.Value is BetaManagedAgentsAgentCustomToolUseEvent call && e.EvaluatedPermission?.Raw() == "allow")
        await Run(call); // the next event isn't read until this returns
}
```

Waiting inside the loop for a person's decision blocks it in the same way. Move slow tools and approvals into their own tasks so that the loop keeps reading events, and follow the Managed Agents client rules for async tools when you do.